Xero will not let a bank line be reconciled without an account code, so the "Uncategorized Expense" and "Ask My Accountant" categories familiar from QuickBooks never appear in it. A Xero close therefore needs a different marker of unfinished work. Anthropic's month-end-prep skill (Small Business plugin) uses money that has moved without yet being matched to any bill, invoice, or spend/receive transaction: the bank lines still unreconciled at month end.